**Other ways that organization rules stop applying**

Organization-wide Claude Approvals rules can end without anyone touching the **Organization policy** switch, and the same cleanup is needed. Beforehand, strip the shared local (`"@name"`) and shared classifier (`org/<name>`) references out of repository policy files; wherever no rules will remain, review GitHub's handling of stale approvals and drop the **Claude Approvals** check as a requirement. Claude's approving reviews on those repositories' open pull requests get dismissed last. Two actions have this effect: deleting the organization's policy file, and removing the Claude GitHub App from the config repository.